**`page.render()` in pypdfium2**

In pypdfium2, a Python binding for Chromium's PDFium library, `page.render()` turns a PDF page into a bitmap. The pdf skill reference of the research agent in Anthropic's claude-agent-sdk-demos repository opens a file with `pdfium.PdfDocument`, takes the first page by index 0, and renders it with `scale=2.0` for higher resolution and `rotation=0` for no rotation. The bitmap's `to_pil()` method returns a PIL Image, which is saved as a PNG.

```python
import pypdfium2 as pdfium
from PIL import Image

pdf = pdfium.PdfDocument("document.pdf")
page = pdf[0]  # First page
bitmap = page.render(
    scale=2.0,  # Higher resolution
    rotation=0  # No rotation
)
img = bitmap.to_pil()
img.save("page_1.png", "PNG")
```